A developer adding server-side summarize-and-continue behavior to a long Claude API session has two forms of compaction to consider, one driven by a token threshold and one invoked on demand. The first step is to confirm what the deployment platform supports, using the status and platform details on Anthropic's Compaction page. If both are available there, the form Anthropic's docs favor is on-demand compaction.